Amara, a QA lead, has one model scoring everything about the code that Claude writes for her team, from missing brackets to whether the answer fits the request. A developer suggests dropping the model altogether and only running parsers. She wonders which of them should judge what.

The evaluation taught in the Claude Academy course "Claude with Google Cloud's Vertex AI" uses both and divides the work. The code grader, made of functions that attempt to parse the output, takes two criteria: Format (only the requested Python, JSON or Regex, with no explanations) and Valid Syntax (the output parses as the intended language). The model grader, in which a model scores the response, takes Task Following: whether the response directly addresses what was asked and is accurate. Amara keeps both graders, because together they provide a comprehensive evaluation of the generated code.